**`CLAUDE_CODE_PRINT_BG_WAIT_CEILING_MS`**

`CLAUDE_CODE_PRINT_BG_WAIT_CEILING_MS` caps how long Claude Code waits idle for background work, such as subagents and workflows, once the final turn has ended in non-interactive mode (the `-p` flag). The value is in milliseconds and defaults to `600000`, which is 10 minutes. A value of `0` means waiting indefinitely. Every time Claude takes a turn to handle a background result, the idle wait begins again. The variable needs Claude Code v2.1.182 or later.

```bash
export CLAUDE_CODE_PRINT_BG_WAIT_CEILING_MS="0"
```